A Java developer at a public library wrapped her catalogue chatbot's Claude API call in a try/catch, expecting an exception whenever the prompt couldn't be stored for reuse. Nothing was ever thrown, yet costs never fell.

Prompt caching fails quietly in this case. When a prompt is below the model's minimum cacheable length (512 tokens on Claude Sonnet 5.6, for example), the Claude API processes it uncached and returns no error, even if it carries `cache_control`. The check belongs on the response's usage fields, which count tokens written to and read from the cache:

| Where | Written | Read |
| --- | --- | --- |
| API response | `cache_creation_input_tokens` | `cache_read_input_tokens` |
| Java, PHP | `cacheCreationInputTokens` | `cacheReadInputTokens` |
| C#, Go | `CacheCreationInputTokens` | `CacheReadInputTokens` |

If both are 0, the prompt wasn't cached, and its length is the likely reason. Amazon Bedrock documents its own failure behavior and field names.